**If Graphify, through Claude, lists the tests and files affected by my change, can I treat that as the full list?**

No. The Graphify plugin answers from an indexed graph of your repository, so its results are only as complete as that graph's coverage. Its listing is explicit that impact and test results are not guarantees of complete coverage, which means an affected file or a relevant test could be missing from what Claude reports. Semantic symbol matches, where a symbol is found by meaning, carry a similar caveat: they are suggestions. Use the output as evidence for where to look, and confirm a semantic match against the source location before relying on it.